**`builtinBrowserEnabled` and the built-in browser site policy keys**

`builtinBrowserEnabled` is the managed-configuration key called "Allow the built-in browser" in Claude Desktop on 3P, the third-party deployment of the desktop app. Three further keys cover sites: `builtinBrowserDefaultDomainPolicy` is "Default site policy in the built-in browser", `builtinBrowserAllowedDomains` is "Allowed sites in the built-in browser", and `builtinBrowserBlockedDomains` is "Blocked sites in the built-in browser". All four belong to the Capabilities category and carry the Admin Console badge, meaning they also work with that kind of deployment.